"Possession is not authorization" is the principle that SEP-2567 (created 2026-03-11) gives, as non-normative guidance, to authenticated Model Context Protocol (MCP) servers that use state handles. A state handle is a server-minted ID, such as a `basket_id`, passed between tool calls. Holding one should not by itself grant access: the server should validate the pair `(handle, auth_context)` on every call. The reason is exposure, since handles will end up in chat logs, copy-paste buffers and subagent prompts.